**Q: My hand-written SSE reader for the Claude Messages API closes the current text block whenever it gets something other than a delta. Sentences occasionally lose their endings. Ideas?**

A `ping` event is a likely cause. It looks like `{"type": "ping"}` and can arrive while a content block is still open, not only between blocks. Anthropic's web search example on Claude Opus 5.6 has one inside the first text block, between two `text_delta` events:

```sse
event: content_block_delta
data: {"type":"content_block_delta","index":0,"delta":{"type":"text_delta","text":" the current weather in New York City for you"}}

event: ping
data: {"type": "ping"}

event: content_block_delta
data: {"type":"content_block_delta","index":0,"delta":{"type":"text_delta","text":"."}}
```

A reader with your rule would lose that final period. Keep the block open until the `content_block_stop` event with the matching `index` arrives.